**Dropping the fallback credit token: required or optional**

Dropping the token, meaning retrying a refused request without it, is sometimes mandatory in Claude's fallback credit beta (`fallback-credit-2026-07-01`) and sometimes a choice. After more than 5 minutes it is the only fix, and the API says so:

```text
fallback_credit_token: has expired; retry without it
```

It is one of two fixes when the retry's model isn't a permitted fallback model (the other is switching to a permitted one) and when a field, message or beta differs from the refused request (the other is restoring it).